**Can I just reference the scan-plugins action at `@main` so I always get the newest version?**

No. The README for scan-plugins, the Claude-based policy scanner for external plugin marketplace entries in anthropics/claude-plugins-community, is explicit: "Always pin to a commit SHA, never `@main`." Your workflow step should name a specific commit:

```yaml
- uses: anthropics/claude-plugins-community/.github/actions/scan-plugins@<PINNED-SHA>
```

Replace `<PINNED-SHA>` with the commit you want to run. For guidance on SHA pinning, the README points to `validate-plugins/RELEASING.md`, which belongs to the companion validate-plugins action in the same `.github/actions` folder.